# Timeline of a Build With the dcf-model Skill

A user asks for an intrinsic value analysis, a company valuation by Discounted Cash Flow (DCF) methodology, or a detailed model with growth projections and terminal value. These are the requests that the `dcf-model` skill in Anthropic's `anthropics/financial-services` repository is written for. Its instructions to Claude set the following sequence.

**Data.** By default, Claude draws on all information the user supplies and on the available MCP servers.

**Layout.** Row positions for every section are defined before any formula is written. Headers and labels go in first, section dividers and blank rows second. Formulas follow, using the locked row positions, and are tested immediately after creation.

**Throughout the build.** Each hardcoded value gets a cell comment at the moment it is created, in the format "Source: [System/Document], [Date], [Reference], [URL if applicable]". Every blue input needs its comment before the next section begins. Saving comments for the end, or writing "TODO: add source", is ruled out.

**Five checkpoints with the user:**

1. After data retrieval, the raw inputs block of revenue, margins, shares and net debt is confirmed before projecting.
2. After revenue projections, the top line and growth rates are confirmed before the margin build.
3. After the free cash flow build, the full schedule is confirmed before computing WACC (weighted average cost of capital).
4. After WACC, its calculation and inputs are confirmed before discounting.
5. After terminal value and present value, the equity bridge (EV → equity value → per share) is confirmed before the sensitivity tables.

The pauses exist because a bad margin assumption discovered after the sensitivity tables means rebuilding all downstream work.

**Delivery.** For a standalone .xlsx file, Claude runs `python recalc.py model.xlsx 30` and fixes errors until the status reads "success", leaving zero errors such as #REF!, #DIV/0! or #VALUE!.